**Q: I spotted something called testdino-runs in the claude-plugins-community repo. What is it for?**

testdino-runs is a skill in the TestDino plugin, found in the GitHub repository anthropics/claude-plugins-community at `testdino/skills/testdino-runs/SKILL.md`. TestDino connects Playwright, CI/CD and AI coding agents to a team's test data through the TestDino MCP server, and this skill deals with automated test results.

Its description gives four uses. You can inspect automated test runs, list tests that failed or are flaky, debug a failing testcase with historical context, and filter runs by branch, commit, author, environment, browser, status or tags. When a request is about automated test results, the skill directs the agent to use TestDino's tools.